Legacy zero data retention (ZDR) and Enterprise Frontier Safeguards (EFS) ZDR share two defenses, Claude alignment and real-time classifiers, and differ in a third. Only EFS ZDR has automated safety monitoring, which detects an attack split across requests and creates a case for review. Anthropic historically relied on classifiers that screen individual requests for misuse in order to offer legacy ZDR safely, but it says sophisticated attacks generally span multiple queries, so one request might look harmless on its own.